**`vimInsertModeRemaps` in Claude Code**

`vimInsertModeRemaps` is a Claude Code setting for Vim mode, the Vim-style editing mode of the prompt input. It maps a two-key INSERT-mode sequence, such as `jj`, to Escape, and it goes in your user settings. It is separate from the keybindings file, which remaps Claude Code shortcuts but can't remap Vim motions.